`CLAUDE_CODE_GZIP_REQUEST_BODIES` is an environment variable that controls request compression in Claude Code. Version 2.1.300 changed large requests to api.anthropic.com so that they use gzip compression even when telemetry is disabled. Setting the variable to `0` turns that compression off:

```bash
CLAUDE_CODE_GZIP_REQUEST_BODIES=0
```